**We built a claude.ai Project with all our style rules and reference docs. How do I link our Slack channel to it for Claude Tag?**

You can't; a channel can't be pointed at a Project. Projects in claude.ai are separate from Claude Tag, and Claude doesn't read a Project's instructions or its knowledge when it works in Slack. For standing guidance like style rules, put it in the channel's custom instructions, which Claude Tag reads in every session in that channel and which outrank channel memory. An Owner or Claude Tag admin can write them, and channel members can edit them from the channel's Configure page unless an admin has restricted editing to admins.